Halfway through connecting his company's self-hosted GitHub server to Claude for automated pull request reviews, Marcus, a systems administrator, gets stopped by the message "Public cannot be private." Trying again produces the same error.

This error appears during setup of Code Review for Claude Code on GitHub Enterprise Server (GHES), the self-hosted version of GitHub. It means the GHES hostname doesn't resolve to a publicly routable IP address. Code Review reaches the server over the internet, so an internal or private network address won't work.

Marcus needs to update DNS or the network configuration so that the hostname resolves to a public IP address, and then retry the setup. Code Review is offered on Team and Enterprise plans, except for organizations with zero data retention enabled.